**How to migrate a prototype to the MCP Events Extension (SEP-3415)**

Some implementations were written against the design sketch that preceded SEP-3415 (created 2026-10-05, Final). These steps follow the design as accepted, so confirm details against the current MCP specification.

1. **Check the protocol revision.** The extension is not defined under revision `2025-11-25` or earlier.
2. **Move the capability.** Prototypes advertised a top-level `events` capability, and at least one deployed client reads it. That key is not part of the extension. Migrate to the `extensions` entry used in capability negotiation.
3. **Update the error code numbers.** They differ from the sketch.
4. **Add `resultType` to results.** The `2026-07-28` revision requires this field.
5. **Keep the rest.** Apart from steps 2 to 4, methods and payloads are as the sketch defined them.

Existing MCP traffic needs no change, since the extension only adds. Its additions are methods under `events/`, notifications under `notifications/events/`, one optional field on the `subscriptions/listen` filter, and five error codes. No existing message is altered, including `notifications/resources/updated` and the `list_changed` notifications. Mixed deployments behave predictably: a server without the extension replies to `events/*` with `-32601` (Method not found), and a client without it never sends those requests.

Do not wait for a version field while migrating. Neither event types nor occurrences carry `schemaVersion`, and subscribing involves no version negotiation. Evolve a schema additively, and when an event type is removed or changes in a breaking way, have the server terminate the affected subscriptions. A `payloadSchema` hash in `_meta`, echoed on each `EventOccurrence`, is only a possible later addition, best revisited once the core protocol settles tool naming and versioning.